**Q: After Zoom's token exchange, I think I should persist more than the two tokens: the granted permissions too, and an absolute expiry time. Does the Zoom plugin's example do it that way?**

It does. The example `handleOAuthCallback` function in the Authorization Patterns reference of the Zoom plugin for Claude reads `access_token`, `refresh_token`, `scope` and `expires_in` from the token exchange response. It then saves four values: the access token, the refresh token, the scope for later permission checks, and an expiry computed as `Date.now() + (expires_in * 1000)`.

```javascript
const { access_token, refresh_token, scope, expires_in } = response.data;

await saveTokenToDatabase({
  accessToken: access_token,
  refreshToken: refresh_token,
  scope: scope,
  expiresAt: Date.now() + (expires_in * 1000)
});
```

The function finishes by returning `{ access_token, scope }`.